Answering Instagram direct messages (DMs) and comments from Claude begins with signing in with Instagram. That sign-in brings the user's conversations and comments into view, and from there the user sends the replies that they approve. The tool that provides this is the plugin named Instagram, which appears in the Claude marketplace.